An IT administrator at a freight company has rolled out Claude to several hundred employees and wants all of them linked to the company's work tools without chasing each person. The company already manages its logins through Okta.

Anthropic announced enterprise-managed authorization for MCP connectors on June 18, 2026, and it covers this case. MCP connectors, built on the Model Context Protocol, give Claude context from the tools a team already uses. The feature lets admins provision those connectors for the whole organization through their identity provider (IdP), the system that governs employee access, starting with Okta. Authorization is configured centrally by the organization, so the administrator does the work in one place. Each employee then gets connector access automatically on first login.